Before a client meeting, an account executive had a company profile prepared. A colleague in research asks her for the saved data on business lines, valuation multiples and comparable companies, and she finds none.

That is expected with the tear-sheet skill in the S&P Global plugin (anthropics/financial-services on GitHub). The skill saves data from S&P Capital IQ into intermediate files under `/tmp/tear-sheet/`, and three of them serve Equity Research, IB/M&A and Corp Dev tear sheets but not Sales/BD:

- `segments.csv`, with columns `period,segment_name,revenue,source`
- `valuation.csv`, with columns `metric,trailing,forward,source`
- `peer-comps.csv`, with columns `ticker,metric,value,source`

Files that are irrelevant to the current audience type need not be created, so a Sales/BD run can lack all three. Her colleague would look for them after an Equity Research, IB/M&A or Corp Dev run.